**Check for Updates…** is the menu item that updates Claude Desktop. Select **Claude > Check for Updates…** on macOS or **Help > Check for Updates…** on Windows. A Microsoft Store install is updated in the Store instead. If your organization turns off auto-updates, the item is hidden, so ask your administrator for the update.